**Q: `MessageParam` still shows `Role` and `Content` in IntelliSense after my move to the Claude C# SDK v13, so I figured I can set them like in v12. Wrong?**

Yes, they are there for reading only. In v12, `MessageParam` was a class whose `Role` and `Content` you set. In `Anthropic` v13 it is a union of `UserMessageParam`, `AssistantMessageParam` and `SystemMessageParam`, and neither property can be set on the union. A `with` expression therefore goes on the class for the role:

```csharp
var user = new UserMessageParam("Hello, Claude");
var edited = user with { Content = "Hi again, Claude" };
```

Starting from a union value, reach the role's class through `TryPickUser`, `TryPickAssistant`, `TryPickSystem`, `Switch` or `Match`. The class converts back to the union implicitly.